AWS SigV4 signing authenticates the curl request that creates a Message Batch on Claude Platform on AWS. Three options do the work: `--aws-sigv4` names the region and `aws-external-anthropic`, `--user` supplies the access key ID and secret access key, and the `x-amz-security-token` header passes the session token.

```bash
--aws-sigv4 "aws:amz:$AWS_REGION:aws-external-anthropic" \
--user "$AWS_ACCESS_KEY_ID:$AWS_SECRET_ACCESS_KEY" \
-H "x-amz-security-token: $AWS_SESSION_TOKEN"
```

They are added to a POST to `https://aws-external-anthropic.$AWS_REGION.api.aws/v1/messages/batches`.